# Error reports that Claude for M365 sends to Sentry

Claude for M365, the Claude add-in for Office apps, reports errors to Sentry. What a report holds depends on how the user signed in: with a Claude account, or through a third-party platform deployment, in which the add-in is pointed at an organization's own cloud.

**Claude account sign-in.** A report identifies the user by account ID. It records the type of error, the place in the add-in's code where it occurred, the name of the failed tool, and further failure details such as IDs and counts. It lists the add-in pages visited before the error and the hosts the add-in contacted, and a connector's host can be among them. The browser's user agent string is included whole, which names the operating system and usually the browser and its version.

Before such a report leaves the device, the add-in strips the error text, a failed tool's input, and the names of files, skills, and connectors from the fields known to carry them. This filter works by field name, so the same text in a field it does not name stays in the report. Until November 2026, these reports also included the error text and those names, which could include conversation and document content.

**Third-party platform deployments.** After the add-in has loaded the user's sign-in, a report is limited to the error type, the code location, the add-in's version, the Office app with its platform and version, the sign-in type, and the name of the built-in tool that failed. Earlier reports, such as those raised on the sign-in page, are broader. They also include other failure details, the contacted hosts, the add-in pages visited, and the user agent string.